Only a Claude Code plugin marketplace fetched through a `github` or `git` marketplace source under `github.com/anthropics/` may call itself `agent-skills`, `life-sciences`, `knowledge-work-plugins`, `financial-services-plugins`, or `first-party-plugins`. The same restriction covers `anthropic-agent-skills`, `anthropic-marketplace`, `anthropic-plugins`, `claude-code-marketplace`, `claude-code-plugins`, `claude-plugins-official`, `claude-for-legal`, `claude-for-financial-services`, and `claude-tag-plugins`. These fourteen are Claude Code's official marketplace names, reserved against every other marketplace.